**Q: Checking my understanding of Zoom's Client View startup: `ZoomMtg.join()` goes inside the `success` callback of `ZoomMtg.init()`, right?**

Yes, that is how the full Client View example is arranged in the Zoom plugin's Meeting SDK web reference, part of Anthropic's knowledge-work-plugins repository. Client View is the full-page Zoom meeting UI. The example imports `{ ZoomMtg }` from `@zoom/meetingsdk` and calls `ZoomMtg.checkSystemRequirements()`. Next come `ZoomMtg.preLoadWasm()`, which preloads WebAssembly for faster init, and `ZoomMtg.prepareWebSDK()`. Only then does it call `ZoomMtg.init()`, with the join nested in init's `success` callback. Shortened, it reads:

```javascript
import { ZoomMtg } from '@zoom/meetingsdk';

console.log(ZoomMtg.checkSystemRequirements());

ZoomMtg.preLoadWasm();
ZoomMtg.prepareWebSDK();

ZoomMtg.init({
  leaveUrl: '/meeting-ended',
  disableCORP: !window.crossOriginIsolated,
  success: () => {
    ZoomMtg.join({
      // join options
    });
  },
  error: (err) => console.error('Init error:', err)
});
```